**Q: We have good backups of our Claude Code self-hosted Agent Proxy VM. After an exposure, I assume the quickest fix is restoring one onto a fresh machine?**

Don't do that. The old proxy's files and its backups must not be reused. Build the replacement on a new VM or pod, and give it a new Agent Proxy key, new certificate authorities (CAs), and a new cloud identity if it needs one.

Your settings and request hook do need to be applied again, but take them from copies that were kept off the old machine. Leave the runners for the end: start new ones last, and make sure the old CAs are removed from them.